The Statement Auditor plugin in the Claude marketplace includes four components: audit-xls, nav-tieout, xlsx-author and statement-auditor. Of these, audit-xls checks spreadsheets, nav-tieout ties an LP statement to the fund's NAV pack, xlsx-author writes a .xlsx file to disk, and statement-auditor reviews a batch of LP capital-account statements against the NAV pack before distribution.